The owner of a bike-shop parts-ordering agent asks a simple thing: "What am I getting for the extra money?" The developer has tested prompt edits along with fast mode, the Claude API option that gives faster output and costs more, and has only the fastest configuration written down.

Whenever a lever that costs money was measured, the report leads with two results side by side. One is the best configuration at no more than today's cost. The other is the best within the owner's cost limit. Each shows seconds, quality, cost per task and the number of runs behind it.

The first result shows what the changes give with no money added. The gap between the two is what the extra dollars buy, which answers the owner's question. Showing the dearer configuration alone would hide what the other changes did.